Noor maintains an open-source library and its Model Context Protocol (MCP) server. She wants to mark the README as meant for people, fairly important and recently edited, and her first attempt placed those three values next to `uri` and `name` at the top level.

In MCP specification 2026-07-28, these hints belong together inside the resource's optional `annotations` object:

```json
{
  "uri": "file:///project/README.md",
  "name": "README.md",
  "title": "Project Documentation",
  "mimeType": "text/markdown",
  "annotations": {
    "audience": ["user"],
    "priority": 0.8,
    "lastModified": "2025-01-12T15:00:58Z"
  }
}
```

Here `audience` addresses the file to the user, `priority` rates it 0.8 on the 0.0 to 1.0 importance scale, and `lastModified` records the last edit as an ISO 8601 timestamp. Noor's fix is to move her three values under `annotations`.